**Q: Which tools does Claude get while a `/steward` watch runs in Claude Code, and are the restrictions always on?**

When Claude acts without a message from you during a watch (its ongoing pull request work after `/ship` or `/steward`), Claude Code limits its `gh` and `git` commands to a short list. It also refuses tools that the watch doesn't need, such as connectors, `WebFetch`, and `WebSearch`. Type `/ship terms` while the watch runs to see the limits.

They aren't always on. In a terminal session, if you type a message while Claude is idle, the limits are off while Claude answers it, and while Claude handles a background task's result that arrives during that time. In auto mode, Claude may then be allowed to merge.